Tomás has Claude Code working through a long database migration, and his engineering manager keeps messaging to ask how far along it is. He has been copying terminal output into chat by hand.

He can ask Claude Code to keep an artifact current while the task runs. An artifact is a live web page that Claude Code publishes from the session to claude.ai, and it updates in place as the session continues. Artifacts are available on Pro, Max, Ultra, Team, and Enterprise plans. A prompt like this sets it up:

```text
Turn this migration plan into a checklist artifact. Check items off as you complete them and add a note for anything you skip.
```

The artifact stays private to Tomás until he shares it from the page header. Once he does, his manager can follow progress through the link without reading the terminal.